An identifier starting with `wrun_` belongs to a dynamic workflow run in Claude Managed Agents (beta), and a client that stores one record per run gets it as `workflow_run_id`, together with the run's descriptive details. The record needs a nullable column for `description`, because a workflow may give none. The `name` can come from either the model or the server, and `phases` arrives in the same payload. The event delivering all of this is `workflow_run.created`, and the client should expect a status event afterward.